`effort`, the effort level set inside an agent's `model` object in Claude Managed Agents, is the only field there that escapes full replacement on an agent update (`POST /v1/agents/{id}`). If the update supplies `model` with the same `id` and no `effort`, the stored level stays. If the `id` changes and `effort` is omitted, the level resets to the new model's default.

For an agent already on `claude-opus-5-6`, this body keeps its stored effort:

```json
{"model": {"id": "claude-opus-5-6"}}
```